**`updated_fields` on scan project updates**

`updated_fields` is an optional array of strings on the `claude_code_security_scan_project_updated` activity in the Compliance API feed, `GET /v1/compliance/activities`. It names the settings of a Claude Code Security scan project that changed, for example `"scan_effort"`. The array is empty unless the activity's `action` is `"settings_updated"`. An excerpt of such an activity:

```json
{
  "type": "claude_code_security_scan_project_updated",
  "action": "settings_updated",
  "updated_fields": ["scan_effort"]
}
```